**Q: How do I change my plugin's name or description as it shows in Anthropic's directory? I assumed I'd type it into the portal.**

You change it in the repository. The **Listing details** step in the developer portal shows how the plugin appears in the directory, and those details are read from `plugin.json` and the README.

Before submitting, edit `plugin.json` or the README in the repository and validate again to update a field. After the plugin is listed, its name and short description follow the version that's live. Changing them at that stage means editing `plugin.json` or the README and publishing a new version, which Anthropic checks before it can go live.